# Review: Draft Claude Desktop Profile for a Claude for Government Rollout

A colleague tested Claude Desktop on one machine, used the **Export** menu in its configuration window to produce files for the device management system, and drafted a Windows profile with these values:

```text
bootstrapUrl = https://claude.agency.example
trustBootstrapDelivery = true
```

The host `claude.agency.example` is a reverse proxy that the agency runs under its own domain.

**Comment 1: the host is an alias.** A reverse proxy, redirect, or DNS record set up by the agency does not work here. Claude for Government answers sign-in only on the host provided to the agency, and the app accepts sign-in addresses only on the host in `bootstrapUrl`. Use the provided host exactly.

**Comment 2: the path is missing.** The app takes the value as written, so it must end in `/gateway-api/user/bootstrap`.

**Comment 3: the trust switch came along.** `trustBootstrapDelivery` is the key behind **Trust bootstrap-delivered settings**. On the test machine it should have stayed off, since turning it on makes the app trust whatever the host delivers without asking, connectors and on-device helper scripts included. The app already extends that trust when the address comes from machine-wide device management. Switch it off in the **Source** section and export again so the files omit it.

**Comment 4: required fleet keys are absent.** A profile built from exported files has to set the fleet deployment keys before it ships. In macOS and Windows profiles, every value is a string.

| Key | Value |
| - | - |
| `bootstrapUrl` | `https://<claude-for-government-host>/gateway-api/user/bootstrap` |
| `disableDeploymentModeChooser` | `true` |
| `deploymentMode` | `3p` |

`deploymentMode` is required on Claude Desktop 4.16336.0 or later. Earlier versions read `disableDeploymentModeChooser`, so set both.